A freelance marketer uses Claude for copywriting most of the day. He figures that doing his pitch decks inside PowerPoint might give him a second, separate allowance to draw on when he gets near his limit.

It does not. Use of Claude for PowerPoint is associated with his existing Claude account, the one he signs in with after activating the add-in, and it is subject to the same usage limits. The add-in, generally available on Pro, Max, Team and Enterprise plans, is another place to use that account. When he plans a heavy day of building and revising slides, he should count on the limits he already knows from his account. Anthropic's support article "Understanding usage and length limits" covers the topic.